Requests to improve a Claude skill may arrive once users have tested it, and often they arrive immediately after use, while the context of how the skill performed is still fresh. A skill is a self-contained package, centered on a SKILL.md file, that gives Claude specialized knowledge or workflows. The skill-creator guide, found in the plugin-dev plugin of anthropics/claude-plugins-official, gives this stage its own place in the skill creation process. It is Step 6, and its title is "Iterate".